# What the MCP Registry Stores and What It Checks

The MCP Registry holds metadata about Model Context Protocol (MCP) servers. Publishers add a server with `mcp-publisher`, the official command-line tool, which sends a metadata file named `server.json` to the Registry. The Registry is currently in preview: breaking changes or data resets may happen before general availability, and problems are reported at https://github.com/modelcontextprotocol/registry/issues.

The Registry hosts metadata only, never the artifacts. A server that ships as a package therefore lives in two places. The package goes to a host such as npm, and its description goes to the Registry. The order is fixed: the package is published first, and the server is published to the Registry afterward.

Because the metadata and the package are stored apart, the Registry verifies that the two match. For an npm package, that check requires an `mcpName` property in `package.json`:

```json
"mcpName": "io.github.my-username/weather"
```

Packages of other types (PyPI, NuGet, OCI and MCPB) follow the same overall publishing flow as npm. The one step that changes is ownership verification, whose mechanism differs for each package type.

A separate check concerns the server's name. Whichever authentication method a publisher uses, the Registry confirms that the publisher controls the namespace in the `name` field of `server.json`. For a server reached at a remote endpoint, the Registry does not confirm that the publisher controls the remote URL. A listing for a remote server thus shows control of the name, not of the URL.